Consider a project in claude.ai's new projects experience that has built up 6,000 sessions. Because that total exceeds 5,000, an attempt to remove it can be turned away with nothing deleted. The refusal takes the form of 409 Conflict, which differs from the 429 or the 503 without an error code that can follow a partial delete. The call in question is Delete project, which Claude Enterprise organizations reach through the Compliance API.